**I curled my MCP endpoint and got a 401. Does that mean Claude can't reach my connector?**

No, a `401` passes the reachability check. The test for a Claude MCP connector is whether the endpoint answers at all when called from a public network:

```bash
curl -i https://your-server.example.com/your-mcp-path
```

Either a `401` or a `405` is an acceptable response here. The results that fail are a timeout or a refused connection. Run the command from a public network, not from inside your own, because claude.ai connectors run on Anthropic's infrastructure and reach your server over the public internet. Once this check passes, continue through the diagnostic checklist with redirects, WAF blocks and OAuth discovery metadata.